**Scanning one service inside a huge monorepo**

Mei's team owns a single folder in a monorepo shared by the whole company. She wants vulnerability results for her service and has considered copying the folder into a throwaway repository to get them.

Claude Security, a beta capability in Claude.ai for Claude Enterprise accounts, makes the copy unnecessary. For each repository in a Project, Mei can set a folder scope and exclude folders she doesn't need covered. This is recommended for large repositories and monorepos, because a narrower scope increases determinism and focuses Claude's attention.

Excluding a folder does not hide it from Claude. When needed, Claude can still trace logic and pull context from across the broader codebase, and that includes excluded folders. Mei should read the setting as a choice about coverage, not as a block on what Claude can read.